Claude Code's mobile device management (MDM) policy affects whether Claude Desktop reads SSH settings from the managed settings file on the same computer. Once any policy key is set in the MDM policy, Desktop by default ignores `sshConfigs`, `sshHostAllowlist` and `disableDesktopLocalSessions` in the file. An admin whose computers have both an MDM policy and a file therefore sets these three keys in the policy. The rule is part of the setup for users who sign in to Desktop with a Claude account.